Meeting recaps are non-promptable on Claude Platform, for the reason of limited instructions, when only the developer writes the instructions and end customers can't add to or change them. In that form, end customers hold a meeting and get a summary of it. A recap product is promptable if end customers can get open-ended output by tailoring the instructions in their own words, prompting edits to the recap, or opening a chat. The two classifications depend on what end customers can do.